Someone who wants to search production logs, look into a reliability or security problem, and learn its root cause while staying inside Claude can do so with a connector found in the Claude marketplace. That connector belongs to Sazabi, which describes itself as an AI-native platform for observability and security. The point of the integration is that these three tasks happen within Claude.